# Actions in the Claude Agent SDK email-agent demo

The anthropics/claude-agent-sdk-demos repository contains an email-agent demo whose chat interface can offer the user buttons as well as text. Its Actions Specification (v2) calls these buttons Actions. An Action is a highly specific, executable operation that the user triggers with a single click, and it is personalized to that user's real workflow, vendors, customers and business processes.

Specificity is what separates a good Action from a poor one. "Send payment reminder to ACME Corp for Invoice #2024-001 (15 days overdue)" names the customer, the invoice and the reason. "Archive newsletters from TechCrunch, Morning Brew, and Hacker News older than 30 days" names the senders and the age limit. "Forward bug reports to engineering team with priority assessment" names the content, the destination and the extra analysis. By contrast, "Send email" and "Archive emails" are too generic and should be avoided.

The demo reaches this precision with a hybrid template + instantiation model. A template, written in TypeScript, defines a user-specific pattern together with a handler function that does the work. During the conversation, the chat agent instantiates the template by supplying precise parameters. A payment reminder template can therefore be written once, while the agent fills in the invoice that the current conversation is about.

When the user clicks, code runs directly, with all parameters already filled in. That code has access to email operations, to AI and to external APIs. Each execution is logged, which gives an audit trail and material for debugging.